**I'm new to Zoom development. What does the Chatbot API actually let me do?**

It lets your application send Zoom Team Chat messages as a bot, so recipients see them coming from your bot and not from a person. According to the Zoom Plugin's API Selection Guide in Anthropic's knowledge-work-plugins repository, those messages can be rich and interactive, with buttons, forms, dropdowns and images, and the bot can handle user interactions through webhooks. One example from the guide is a support bot:

```
Bot: "How can I help you?"
[Help Center] [Contact Support] [Report Bug]
```

The bracketed items are buttons that the user can click.